The personal key is made in the Claude Console by choosing yourself under **Linked account** while creating a Developer API key. Use it when a tool that nobody but you runs asks for a key to call Claude. Its reach is either a single workspace or all of the workspaces in which your role allows API use. Because it acts as you, it stops working if you leave the organization or are removed from it.